Domain-wide delegation, configured in the Google Admin console, is required before a Claude Tag service-account connector can reach Google Workspace data in Drive, Calendar, Gmail, or Docs. The service account's delegation entry has to list every scope that the admin entered in the connector's **Scopes** field. If **Scopes** was left empty, the entry must list `https://www.googleapis.com/auth/cloud-platform`, which is the scope that the connector requests by default.